To show how a hierarchical multi-agent workflow turns a client brief into an integrated campaign proposal, Anthropic's guide "Building Effective AI Agents" imagines a marketing agency. Four specialist agents handle market research, creative design, copywriting and media planning. One supervising agent plans the work from the brief, hands out those assignments, combines the results and settles conflicts among the specialists' recommendations before preparing the proposal. That supervisor is called the marketing director agent.